**Pairing an agent with an environment for one run**

Once a managed agent and its environment exist on Claude Platform, running the agent means combining the two into one unit of work, called a session. Pass `agent.id` under the parameter `agent` and `environment.id` under `environment_id`. A `title` can label the run, but it may be left out. The Python SDK's beta method for this step is `client.beta.sessions.create`:

```python
# client is an anthropic.Anthropic() instance;
# agent and environment were created earlier
session = client.beta.sessions.create(
    agent=agent.id, environment_id=environment.id, title="Count lines demo"
)
```